Every afternoon, a systems administrator watches one critical program run out of memory, and he wants to know which quick remedies others have already tried. Sachin Malhotra's September 2026 article lists what Anthropic attempted on its test impact analysis service, which chooses the tests to run on each change. In March, the process reached its memory limit by mid-afternoon on most weekdays. The team found only four bugs. Swapping the memory allocator as a quick hack did nothing; they were trying to optimize garbage collection, which was not really the solution. They did not want to risk memory profiling a singleton, a service running as one instance, that was already under heavy load. Restarting bought less than a day. Anthropic then redesigned the service.